Before stepping away for lunch, Dmitri, who maintains internal tools at a logistics firm, wants to leave Claude repeating a refactoring task. His question is simple: what makes the repetition end if he is not there watching?

A loop run by the Ralph Loop plugin continues until one of two things happens. Either Claude outputs the completion promise, a piece of text chosen with `--completion-promise`, or the loop reaches the iteration limit, a number chosen with `--max-iterations`. Both are set in the starting command:

```
/ralph-loop "your prompt here" --max-iterations 10 --completion-promise "DONE"
```

With these values, the loop ends when Claude outputs `DONE`. If Claude has not output it by the time the limit of 10 iterations is reached, the loop ends there. Until one of those conditions is met, the plugin keeps re-feeding Dmitri's prompt.